**`content_scan` and serving a waiting version**

The `content_scan` field on a plugin version decides whether a waiting version, stored but not yet served, can reach members. While content scanning is on in Claude Enterprise, the version is served only when the field reads `completed` with `pass` or `warn`:

```json
"content_scan": { "status": "completed", "assessment": "pass", "reason": null }
```

It is then normally served without anyone choosing it. It might also never be served, for example when the scan fails or an upload cancels the wait. Plugins API clients should not poll for `latest_version_id` and `served_version_id` to match.